Order of updates explains a flaky cleanup failure in Claude Managed Agents. The SSE (server-sent events) stream announces `session.status_idle` first, and the status that a client can query catches up slightly later. A client that breaks out of its loop and immediately calls `sessions.archive()` or `sessions.delete()` sometimes falls inside that short gap and sometimes misses it. When it falls inside, the response is a 400 with "cannot delete/archive while running".